Buyers read the reply, not the saved files, and a raw YAML block tends to be displayed without being read. A bid record left only in an unopened file therefore counts as not shown. For this reason Claude presents each ingested bid in a summary table within its reply, covering supplier, source file, prices as quoted at each quantity break, and the list named `fields_missing`, while saving the complete record as well. The requirement comes from step 11 of Claude for Manufacturing's supplier-quote-request skill.